**Thousands of PDFs in the queue. Loop over `messages.create`?**

*It works for ten files. I doubt it's the intended approach at this scale on the Claude API.*

For high volume, two features are worth adopting. The Message Batches API processes many PDFs in one request: in the Python SDK you call `client.messages.batches.create(requests=[...])`, and each entry has a `custom_id` plus `params` holding the `model`, `max_tokens` and `messages`, including the `document` block. Prompt caching addresses a different pattern, which is repeated analysis of the same file. For those documents, add `"cache_control": {"type": "ephemeral"}` to the `document` block to improve performance on repeated queries. Use batches for the size of the queue and caching for the files that you query repeatedly.